**Q: I'm auditing access. Am I right that the Claude API can show, for a single Connector, what every RBAC Role grants?**

That's right. The beta Organization endpoints of the Claude API have a call for this, List Connector RBAC Roles, which lists what each of the organization's RBAC Roles grants for one Connector. It sits beside two other read calls:

```
GET /v1/organizations/connectors
GET /v1/organizations/connectors/{connector_id}
GET /v1/organizations/connectors/{connector_id}/rbac_roles
```

The first lists the organization's Connectors, with the most recently added at the top. The second fetches one Connector by its ID. The third takes the same `connector_id` and gives the role-by-role view of grants for that Connector.